**Connecting exchange accounts to Tres Finance in six steps**

Connecting an exchange such as Binance or Kraken to Tres Finance from Claude Code follows a fixed order of six stages. The user first sees an integration guide and chooses the exchange. Claude then looks up which credential fields that exchange needs, gathers them in conversation, and queues the account. After the user gives a final confirmation, the queued accounts are created in a batch. These stages, labelled EX-1 through EX-6, make up the exchange flow of the tres-wallets-upload skill in the TRES Finance plugin.